**Q: Decisions in html-plan are limited to radio buttons, aren't they?**

They aren't. The `doc-ask` block, which html-plan uses to put a decision to the reader, is a form with several kinds of control. Radios pick one option, and checkboxes sharing one `name` pick several. `<textarea name>` and `<input type=text name>` take free text. `<input type=range name min max value>` gives a scale. For ordering items, `<ol class="rank" data-name="x"><li data-value="a">` is drag to rank.

Layout has one helper as well: `<div class="opts-row">` places short options side by side. html-plan is a plugin in Anthropic's claude-plugins-community repository that turns a plan into one HTML page the reader answers in place.